A tester at a food delivery startup has tried for two days to trigger a bug that customers hit during the dinner rush. On his laptop, every order goes through cleanly.

Anthropic's article "Fix software bugs faster with Claude," dated October 28, 2025, describes why local reproduction can fall short. Recreating a production problem locally means building a setup with specific data and simulated user interactions. The benefit is visibility into code execution through breakpoints and step-through debugging.

According to the article, many production issues occur only under specific conditions: combinations of system load, third-party behavior and real user data that staging environments can't replicate. It adds that performance problems and race conditions behave completely differently under artificial test conditions. A clean run on the tester's laptop therefore does not show that the bug is absent in production.